Ahead of each eval round, whoever or whatever is optimizing a Claude app for cost writes down what it expects to see. An expected score alone is not enough: each configuration needs a best guess and an 80% range for both score and cost. The optimizer must also name the outcomes that would show the lever under test is dead, and these are the falsifiers. Together the commitments form the predict-before-measure requirement.